**Quick sanity check that I'm in the correct Anthropic org for my Google Cloud project?**

In the Claude Console, open **Settings** > **Organization** and find **Google Cloud project number**. For Claude Models on Google Cloud (Anthropic managed), that row must show your project's number. Compare it with the number, not the project ID.

When the row is missing altogether, you're probably in another organization. Go to Claude Platform in the Google Cloud console, select your project, select **Anthropic managed**, and click **Open Claude Console**, then look again. Run this check before setting up Enterprise Frontier Safeguards (beta), since Console links open in the organization that the browser is signed in to.